**Anthropic already cleared us to use Enterprise Frontier Safeguards. That covers passing it on to the customers of our Claude product too, doesn't it?**

It doesn't. Approval to use Enterprise Frontier Safeguards (EFS) is one thing, and approval to offer EFS to your customers, which is in beta, is another. Your company needs Anthropic's approval for the second before it can offer EFS.

Ask your Anthropic account team about it. A company without an account team goes to the Anthropic sales team at claude.com/contact-sales.

You've finished the earlier step already: a company that isn't approved to use EFS itself has to apply for EFS first. One platform differs, since Amazon Bedrock has its own guide for applying and setting up EFS.